Setting the §102 bar and the effective filing date for the AIA or pre-AIA regime is the reason Claude asks for a patent's priority date before charting. Alongside it, Claude collects the patent number, which independent and dependent claims are asserted, and any constructions already in play, whether from a Markman order on claim construction, a stipulation or briefing. Claims that are not asserted stay out of the chart unless requested. These questions form the additional patent-mode intake of `/claim-chart` in Anthropic's claude-for-legal repository.